LunarCrush, a plugin in the Claude marketplace, is described in its listing as streaming data directly into AI workflows. The listing names four kinds of streamed data: real-time social metrics, sentiment analysis, trending topics, and market data. This is the listing's own account of what the plugin does.